**Q: So I tried to switch off the Compliance API for our organization through the Claude API's Compliance Settings, and it came back with a 400 and `compliance_api_in_use`. What is it telling me, and who can sort it out?**

The error `compliance_api_in_use`, which has HTTP status 400, means that the Compliance API can't be disabled because your organization has a feature that requires it. To find out which feature is responsible, read the error message, since the message says which one it is. If you need help with the situation, Anthropic's Claude API documentation says to contact Anthropic support.